**Tools of the Bitdefender connector for Claude**

The Bitdefender connector, which can be added to Claude from the Claude marketplace on claude.com, exposes six tools. Its listing gives their identifiers in alphabetical order:

```
digital-footprint-checker
get-product-details
link-checker
list-products
password-generator
phone-number-checker
```

Each identifier is written in lowercase with hyphens between the words. Three of the names end in "checker", two refer to products, and one is a generator.